**Q: The Revolut X plugin is marked "Verified" in the Claude marketplace. That means Anthropic has tested that the plugin's trading tools work correctly, right?**

That isn't what the label is defined to mean. "Verified" is a developer tier, and the Claude marketplace explains it as follows: verified plugins come from developers whose identity Anthropic has verified. The check described is about who the developer is. For Revolut X, the developer shown on the listing is Revolut LTD., and the plugin carries the Verified tier. Read the badge as a statement about the maker's identity, since that is the only thing the marketplace's description of the tier mentions. The plugin itself lets you check balances, view orders, analyze markets and backtest trading strategies on Revolut X through natural language in Claude.